Before approving a new add-on for her finance analysts, Hana wants an exact list of the actions it gives Claude, so she can write them into the team's onboarding notes. The add-on is Idira Secure AI Agents by Palo Alto Networks, shown in the Claude marketplace as "Secure AI Agents." It connects Claude to MCP servers and databases through the Idira Identity Broker. Its marketplace page lists two tools:

```
list_database_targets
run_query
```

Hana copies both names exactly as written. The individual tool matters in this product, because the listing says every request is checked against a deny-by-default policy down to that level, tied to the signed-in user and the agent, and recorded in the audit log. Her notes therefore name `list_database_targets` and `run_query` as the two tools that the Palo Alto Networks plugin lists.